The Claude Academy prompt for a metrics narrative in Claude Cowork has Claude locate a change in the activation funnel, trace its cause, and write it up. It is run with Claude pointed at the folder that holds the week's data:

```
Find the anomaly in this week's activation funnel. Segment by plan, platform, and signup source until you've isolated the driver, check it against what shipped in the same window, and write the "what happened and why" narrative with the two charts that prove it.
```